**Q: I go through a ridiculous number of figure revisions, and then I have to reconstruct what I did for the methods section. Does Claude Science help with either of those?**

It covers both, according to Anthropic's Claude Science product guide. For figures, the guide lists surgical figure iteration in plain language, meaning targeted changes requested in ordinary words, with every version saved. For methods, Claude Science drafts the section from the artifact's provenance bundle, the record of origin that accompanies an output. Both use cases belong to the stage the guide calls "Polish and publish," whose goals include figures with provenance and methods sections that match the code.